**`disableDesktopLocalSessions`**

`disableDesktopLocalSessions` was introduced for third-party deployments in Claude Desktop v4.23118.0 (2026-11-05). It turned off Code sessions that run on the device itself, and sessions in WSL (Windows Subsystem for Linux) counted among them. Code then offered only remote environments such as SSH. Administrators who use it should also set `sshHostAllowlist`.